A caterer is annoyed with a restaurant that has paid late on most of its orders, and she's tempted to say so in her next email. She also has to nudge a loyal wedding planner without sounding cold.

The invoice-chase skill in Anthropic's Small Business plugin scores customers on their payment history and ties each score to a tone. A `repeat-late` customer, late on more than 50% of invoices, gets the Firm tone: direct and stating a deadline, with no warmth but also no accusation. The restaurant would be told when to pay without being blamed. A `good-payer` gets Gentle, which is friendly, assumes an oversight and opens with grace, and that suits the planner if her record earns the score. Between them, `occasionally-late` customers get Neutral, a professional, factual follow-up without judgment.